`programs.efs.status` (`Programs.Efs.Status` in C# and Go) is the user profile field that shows whether an end customer can use Enterprise Frontier Safeguards (EFS), in beta on Claude Models on Google Cloud (Google managed). It should be `active` before a platform sends that end customer's requests. A `pending` status means check again later, and `rejected` means the end customer can't use EFS. In Python, retrieve the profile by its ID, which starts with `uprof_`:

```python
client = anthropic.Anthropic()

profile = client.user_profiles.retrieve(profile_id)

print(profile.programs)
```